The `estimate-follow-up` component is part of Zapier for Home Services, a Claude marketplace plugin for home service businesses. Its job is to chase quotes and estimates that customers haven't approved. It works through Zapier with Jobber, Housecall Pro, ServiceTitan, JobNimbus, DripJobs or Roofr, and it drafts the follow-up messages, which can be texts or emails.